Four cloud offerings end up with an identical model string after an upgrade from Claude Haiku 4.5 to Claude Haiku 5.5. Claude Platform on AWS and Microsoft Foundry start from `claude-haiku-4-5`. On Google Cloud, the Google managed offering starts from `claude-haiku-4-5@20251001`, and the Anthropic managed one starts from `claude-haiku-4-5-20251001`. In each of the four cases, the value to put in place is `claude-haiku-5-5`.